Three franchise regions use the same furniture-assembly helper, and each picked a different home for it: Claude Models on Google Cloud (Google managed), Microsoft Foundry (hosted on Anthropic), and Microsoft Foundry (hosted on Azure). The developer wants one Sonnet version everywhere, with careful reasoning only when a customer's problem is tricky.

Adaptive thinking provides that, because Claude determines whether to think, and how much, on every request. Claude Sonnet 5.6, Claude Sonnet 5.5, and Claude Sonnet 5 support it through the Messages API on all three platforms, so any of them can be the shared choice.

Claude Sonnet 4.6 is the exception. It is listed on Google managed and on Anthropic-hosted Foundry, but not on Azure-hosted Foundry, so standardizing on it would leave the third region uncovered. To request the mode, set `thinking` to `{"type": "adaptive"}`.